Musicians, designers, illustrators, writers, creators, and makers of other kinds can learn practical ways to collaborate with AI by working through four competencies: Delegation, Description, Discernment, and Diligence. Together these are called the 4D Framework, and the Claude Academy course that teaches them to this audience is "AI Fluency for creative work".